The primary thread of a Claude Managed Agents (beta) multiagent session is the session-level event stream. In such a session a coordinator agent delegates to subagents, each running in its own thread. The primary thread shows the coordinator's trace and a condensed view of subagent activity, made up of thread status transitions and cross-thread messages. It does not show every subagent tool call. For detail on one subagent, use the per-thread endpoints under `/v1/sessions/{sid}/threads/{tid}`.